The Claude Code security review GitHub action applies filtering rules to reduce false positives, which are findings that are not real vulnerabilities. Those rules are customizable. The action can also be tailored to match a team's security policies, including by setting specific rules for the team's codebase and by adjusting sensitivity levels for different vulnerability types.